A garden-center chain's stock-advice agent keeps notes in a memory store on self-hosted Claude Managed Agents with Docker Compose. The developer has stopped the clients for a rollback and wants to shut everything down immediately, without losing recent notes or working files.

Two steps come before stopping the new stack. The first protects the `CMA_SANDBOX_WORKSPACE_KEEP=0` line in `.env`, which turns off idle cleanup, the deletion of idle sessions' `/workspace` files. A value set in the terminal overrides that `0`, so he clears it:

```bash
unset CMA_SANDBOX_WORKSPACE_KEEP
```

The second is a pause that lets idle sandboxes save their memory store files. He checks `CMA_SANDBOX_MAX_IDLE` in the new `.env` and waits 1 minute longer than that value. With defaults, the wait is 2 minutes.